**Trying a desktop driver without the API**

To exercise a computer toolset driver from the Anthropic TypeScript SDK's beta helpers, no request to a model is needed. Write the `tool_use` block by hand, with `toolset_name: 'computer'`, the tool's name and its input. That object is a `BetaToolUseBlock`, and the driver instance (`desktop`, a `BetaAbstractComputerToolset20260801` subclass) answers it through `toolResult()`.

```ts
await desktop.toolResult({ type: 'tool_use', id: 'toolu_1', toolset_name: 'computer', name: 'left_click', input: { coordinate: [640, 360] } });
```